`/claude-api hillclimb`, a Claude API skill that improves an app iteratively against an existing eval, can be used for what Anthropic calls the "folded in vs kept" comparison. A team first folds one subagent into a skill plus tools in the main agent loop. The team then lets hillclimb iterate on the skill and the tool descriptions, and sees whether the folded version matches or beats the original subagent.